**Q: I spend my day in Claude Code in the terminal and check things on my phone. Is Claude Docs browser-only?**

It isn't. You can ask for a doc wherever you talk to Claude.

In Claude Code, ask Claude to turn the current session into a spec, runbook, or readout. In the terminal, Claude gives you a link to open the doc on the web. On desktop, the doc opens in the side panel.

In the Claude app for iOS and Android, request a doc in any conversation and check back later for the result. Open it from the Artifacts tab to view it full screen. You can edit it there too.

On web and desktop, ask in any conversation or start from the Artifacts tab.